Keeping CLI-defined subagent definitions in a JSON file, rather than typing the object on the command line, works in Claude Code under two conditions. The version must be v2.1.281 or later, because earlier releases took inline JSON only and reported a path as invalid JSON. The run must also be non-interactive, using `-p` or `--print`. With both conditions met, pass the file's path as the value of `--agents`.